The case for turning off thinking, so that Claude replies on the Messages API with no reasoning first, rests on one of two conditions. In the first, a short task has been measured at `low` effort and is still too slow. In the second, the code was built and tested with no thinking, and thinking stays off until that code can be tested again. Either way, the model must be one that allows the option.